`autoCompactWindow`, set for a model under `modelSettings`, is the way to keep a 1M auto-compact window in the Claude Agent SDK for TypeScript. It matters because version 0.3.334 changed the per-model default for auto-compact to near 400K on most current 1M models. At that release the new default was still rolling out, although it was already on with third-party providers.